**Four prefixes in the EFS S3 template start with `review-`. What does the review role do in each?**

In customer-owned storage for Enterprise Frontier Safeguards (EFS, in beta) on Amazon S3, the IAM role ending in `review` works like this:

| Prefix | What Anthropic does |
| --- | --- |
| `review-cases/` | Writes, reads and lists Safety Cases |
| `review-summaries/` | Writes summaries |
| `review-notices/` | Writes Safety Notices |
| `review-responses/` | Reads and lists your team's responses |

The role can permanently delete cases, summaries and Safety Notices. It can't write, change or delete one of your responses, and it can't read a Transcript. On the bucket's KMS key, it has `kms:GenerateDataKey` and `kms:Decrypt`.